# Postmortem: The Summarizer Pod That Presented an AWS Token

**What happened.** A new EKS deployment of our summarizer could not reach the Claude API. It authenticates with Workload Identity Federation (WIF), which exchanges a Kubernetes-projected service-account token for an Anthropic access token.

**Investigation.** To take the application out of the picture, we repeated the exchange by hand from a shell in the pod:

```bash
JWT=$(cat "$ANTHROPIC_IDENTITY_TOKEN_FILE")

curl -sS https://api.anthropic.com/v1/oauth/token \
  -H "content-type: application/json" \
  -d @- <<JSON
{
  "grant_type": "urn:ietf:params:oauth:grant-type:jwt-bearer",
  "assertion": "$JWT",
  "federation_rule_id": "$ANTHROPIC_FEDERATION_RULE_ID",
  "organization_id": "$ANTHROPIC_ORGANIZATION_ID",
  "service_account_id": "$ANTHROPIC_SERVICE_ACCOUNT_ID",
  "workspace_id": "$ANTHROPIC_WORKSPACE_ID"
}
JSON
```

The reply was a `401` `authentication_error` reading `Authentication failed`. We lost time rereading it, because that response is opaque and names no cause. The deny reason is recorded in the Claude Console, on the authentication history page at `https://platform.claude.com/keys/workload-identity?tab=history`.

**Root cause.** The manifest had pointed `ANTHROPIC_IDENTITY_TOKEN_FILE` at the token that IAM roles for service accounts (IRSA) injects for AWS calls. That token carries `aud: sts.amazonaws.com`. Our federation rule, which decides which tokens are accepted, makes two checks in its `match` block:

```json
"match": {
  "subject_prefix": "system:serviceaccount:inference:inference-worker",
  "audience": "https://api.anthropic.com"
}
```

`subject_prefix` is compared with the Kubernetes `sub` claim, and `audience` with `aud`. The IRSA token failed the second check. An `aud` that disagrees with the rule is the most common EKS-side reason for a denied exchange.

**Fix.** We left the rule alone and projected a dedicated `serviceAccountToken` with `audience: https://api.anthropic.com`, mounted it at its own path, and pointed the variable there.

**Follow-up.** On-call notes now send engineers to the authentication history page first and to the token's audience second.